An estimator at a make-to-order shop has a bracket with several machining steps and wants to check every hour without digging through paragraphs. The quote-build skill in the Claude for Manufacturing plugin (GitHub repository anthropics/claude-plugins-official) lays this out as a table on the internal cost sheet, inside that sheet's delimiters, with one row per operation.

Each row has ten columns: Op, Work center / cell, Rung, Path, Cutting data basis, Setup h, Run min/pc, Other rungs, Variance drivers and Toolpath check. The rung is the operation's level, 1 to 4, on the skill's hours ladder, which takes the best available basis first. The layout exists because a time read off a current routing and a time that Fusion produced with library feeds deserve very different amounts of trust. The table stays internal, and the customer quote carries prices.